**Revoke the old CA: replacing your own CA on a Claude Enterprise MCP tunnel**

"Revoke the old CA" is a late step in the Claude Enterprise MCP tunnel procedure for replacing a certificate authority (CA) that you supplied together with its key. In this step you ask an Owner (the Owner or Primary Owner role) to revoke the CA that carries the old fingerprint, which you recorded at the start. The Owner does this under **Certificates** on the tunnel's page in claude.ai. The step has one precondition: the test of the tunnel with a tool call must already have passed.